Change champions, in Anthropic's Enterprise AI Transformation Guide, are individuals to identify and empower at every organizational level, in addition to the larger AI steering committee. They should include respected managers who influence their peers, technical experts who understand both legacy systems and AI capabilities, early adopters enthusiastic about innovation, and skeptics whose questions reveal legitimate implementation concerns. The guide says to provide them with additional training, direct access to leadership, and recognition that elevates their status while making their advocacy visible across the organization.